`configLibrary/` holds the files in which Claude Desktop on third-party (3P) stores API keys that a user saves in the in-app configuration window. The keys are encrypted with the operating system's secure storage where the app can use it: Keychain on macOS, DPAPI on Windows, and GNOME Keyring or KWallet on Linux. Encryption requires Claude Desktop 4.4212.0 or later. That version also encrypts a key saved by an earlier release, at the next launch where secure storage is available.